Priya takes part in the Model Context Protocol (MCP) Infrastructure Working Group and has three items on her list: moving a meeting to another time, a new design for an automation, and a routine upgrade to something the group owns. She is unsure who signs off on each.

The group's charter assigns a different authority to each kind of decision about its own work. Meeting logistics and scheduling are decided autonomously by the Infrastructure WG Leads, who also set the group's priorities autonomously. Infrastructure and automation design within scope is decided by Infrastructure WG consensus. Routine maintenance of Infrastructure WG-owned infrastructure is decided by infrastructure maintainers, within agreed policy. Priya's meeting change goes to the Leads, her design needs the group's consensus, and the upgrade rests with the infrastructure maintainers as long as it stays within agreed policy.